# Decision guide: which write path for a Google Sheets tabular review

The tabular-review skill (corporate-legal plugin, Anthropic's claude-for-legal GitHub repository) ranks three ways for Claude to produce a Google Sheets review grid. Write access has to be verified before it is relied on, and a failed check leads to the next option.

**Is Sheets the right target?** The skill's spec favors it when a deal team plans to split verification work, since Sheets handles concurrent review better than a local `.xlsx`. It also has an edge when the documents are in Drive, as VDR (virtual data room) exports and internal repositories commonly are, because each document name can link natively to its file.

**Is a `gdrive` or `gsheets` MCP server connected with write/create capability?** If so, this is the first choice. Claude creates the spreadsheet, writes the sheets and sets formatting via the API.

**Otherwise, are application default credentials (ADC) in place?** This second path needs `gcloud auth application-default login --enable-gdrive-access` set up by the user and Python `google-api-python-client` available. Creation uses `sheets.spreadsheets().create()`, and formatting uses `batchUpdate`.

**Neither one?** Claude writes CSV files, tells the user to import them into Sheets, and supplies a `format-instructions.md` for adding color coding and data validation manually. These files must escape embedded commas, double quotes and newlines with RFC 4180 quoting.

**On every path,** formula injection is neutralized first. Contract quotes, party names, registered agent data and CLM (contract lifecycle management) exports count as attacker-controlled. Text from a document, tool result or user paste that could be read as a formula gets a leading single quote, so `'=SUM(A1:A10)` displays as text. Controlled column headers and computed values are safe. The skill makes this mandatory: a file that fires a macro or exfiltrates data via DDE in Excel is a supply-chain attack on the user.